A developer building a travel-planning assistant watches users stare at a spinner while Claude checks flights, then hotels, then writes an itinerary. She wants text to appear as each step happens.

The Claude SDK tool runner, which is in beta, fits this job. The tool runner is a helper that runs your tools when Claude calls them and manages the request/response cycle. With streaming enabled, each iteration of the runner yields a stream object for one API call, and that object is iterated for events. The code therefore becomes a nested loop: the outer loop walks through turns, and the inner loop walks through the events of the current turn.

In Python, with a runner created using `stream=True`:

```python
for message_stream in runner:        # one per API call
    for event in message_stream:     # events within that turn
        print("event:", event)
```